**Code review: a GitHub Actions federation rule in the Anthropic Terraform provider**

A Workload Identity Federation rule on the Claude API decides which identity tokens can be exchanged for access as a service account. The first draft of this rule matched the repository by name, pasted IDs in as strings, and applied to all workspaces. Here is the approved version:

```hcl
resource "anthropic_federation_rule" "deploy" {
  name      = "research-deploy"
  issuer_id = anthropic_federation_issuer.github.id
  match = {
    claims = {
      repository_id       = var.github_repository_id
      repository_owner_id = var.github_repository_owner_id
      ref                 = "refs/heads/main"
      event_name          = "push"
    }
  }
  oauth_scope = "workspace:developer"
  target = {
    service_account = { service_account_id = anthropic_service_account.ci.id }
  }
  workspace_id = anthropic_workspace.research.id
}
```

**Claims.** The match covers repository, owner, branch and triggering event. IDs replaced the names, since a name can be taken by someone else after a rename or deletion. On GitHub Actions, `repository_id` is the claim that identifies your repository.

**Shared issuer.** GitHub's issuer serves many customers. A rule that didn't name our own repository, project or organization would accept tokens from all of them. The API refuses such rules on certain shared issuers, GitHub Actions and GitLab.com among them, but that check can't be counted on for other issuers.

**References.** `issuer_id` and `service_account_id` now refer to resources, so Terraform destroys the rule ahead of them. While an unarchived rule points at an issuer or service account, the API can't archive either.

**Reach.** `workspace_id` took the place of `applies_to_all_workspaces`, which is for rules that must cover every workspace in the organization. `audience` stays unset because these workflows mint no custom-audience tokens.